**Q: How does the host app tell which of my MCP tools are harmless and which should make the user confirm?**

You tell it through tool annotations, which are hints set on each tool. The security reference of the `build-mcpb` skill, in Anthropic's `mcp-server-dev` plugin, says to set `readOnlyHint: true` on every read tool and `destructiveHint: true` on tools that delete or overwrite.

Hosts surface these hints in their permission UI, the reference explains: reads can be auto-approved, while destructive calls get a confirm dialog. The annotations are meant to be paired with splitting read and write into separate tools, so a tool such as `read_file` carries `readOnlyHint: true` and a tool such as `delete_file` carries `destructiveHint: true`.